A first-year student has six opinions to read for Torts tomorrow and wants notes on each one that will drop straight into the outline she is building, without reformatting them later.

The case-brief skill in the law-student plugin, part of Anthropic's GitHub repository anthropics/claude-for-legal, is built for this. A case brief is a tool for remembering what a case does, and the skill helps her make one in the format she will actually use in her outline. She invokes it as `/law-student:case-brief` and gives it a case name, a citation or the pasted text of the case as its argument. The skill is also meant for plain requests such as "brief [case]", "what's the holding in" or "case brief", and for the moment when a student simply pastes a case.